Plugins, which are bundles of connectors and tools, can bring people to your connector even when you didn't publish the plugin. For that reason, state your product's name on any page that you show between Claude's request and Claude's approval page during sign-up with Claude, a Beta Service. Give that page a single button whose label is one of the allowed phrases. Showing it is your choice: it's the optional Continue with Claude page.